Three analysts have been reassigned to Yuki's forecasting project, and she wants her Rust admin tool to put them into the project's workspace and then show who is in it.

The Anthropic Rust SDK manages workspace members through `client.organization().workspaces().members()`. The method for putting someone in is `add(MemberAddParams)`, which sends `POST /v1/organizations/workspaces/{workspace_id}/members` and returns a `WorkspaceMember` when awaited. To see the roster, `list(MemberListParams)` sends `GET` to the same path and returns `Page<WorkspaceMember>`.

```rust
// add_params: MemberAddParams
client.organization().workspaces().members().add(add_params).await

// list_params: MemberListParams
client.organization().workspaces().members().list(list_params).await
```

Yuki's tool calls `add` for each analyst, then calls `list` to confirm that all three appear in the workspace.